# Troubleshooting an organization's mod in Claude Code

A mod is a plugin that runs code inside Claude Code. For each symptom below, start a session on the affected machine with `claude --debug` and read the debug log. The examples use the mod id `acme-guard@acme-tools`.

**The mod isn't running ahead of users' mods.** Search for the id. A healthy deployment logs `hooks module acme-guard@acme-tools loaded` with `tier prepend`. If the line has `tier user`, Claude Code regards the mod as a user's, and a second line explains that the list passed over it:

```text
prependPlugins names acme-guard@acme-tools, which is not an enabled managed plugin with a hooks module; skipped
```

In managed settings, both `prependPlugins` and `appendPlugins` skip an id whose plugin misses the conditions for an organization's mod. For a directory marketplace, managed `enabledPlugins` must set the plugin to `true`, managed settings must name the marketplace directory by absolute path, and the marketplace must list the plugin by a relative path.

**The order was committed to a repository and nothing changed.** Claude Code ignores `prependPlugins` and `appendPlugins` in a repository's settings file. Move them to managed settings.

**A user reports that their mod doesn't load.** Look for `hooks module left out by acme-guard`, which means the policy mod dropped that plugin's hooks module. The line also shows in the transcript of a session that hot-reloads a plugin directory. On versions before v2.1.326, search for `refused by acme-guard:` and the reason after it.

**Model requests fail with a 403.** The mod's `http.fetch` hook may be denying Claude Code's own model requests. Exempt them in the hook, and in any `.catch` handler on it, before the code that denies:

```javascript
if (next.origin.plugin === 'engine' && next.origin.tier === 'core') return next(e)
```